Multi-agent implementations typically used 3-10x more tokens than single-agent approaches for equivalent tasks in Anthropic's testing, as reported in its January 23, 2026 article "Building multi-agent systems: When and how to use them." A multi-agent implementation here means several LLM instances with separate contexts, coordinated through code. Anthropic traces the extra consumption to three sources: duplicating context across agents, sending coordination messages between agents, and summarizing results so they can be handed off from one agent to the next.